**I run a small shop and my inbox is on Titan. What would Claude actually be able to do for me with Titan MCP, and will it work on whatever plan I have?**

According to the Titan Email listing in the Claude marketplace, Titan MCP, the integration that connects Claude to a Titan business email account, lets Claude search and read your mail, reply and send on your behalf, check availability and book meetings, manage your to-do list, and organize your inbox with labels. It is not guaranteed on every plan. The listing says availability depends on your Titan plan, which varies by provider, and it points to the documentation for details.